**Q: Empty `strictKnownMarketplaces` array in Claude Code: no restrictions, or everything blocked?**

Everything is blocked. `strictKnownMarketplaces` is a managed setting that allowlists marketplace sources (the git repositories, URLs, or local paths that plugin catalogs come from), and an empty list blocks every source, including the official marketplace:

```json
{ "strictKnownMarketplaces": [] }
```

The key has limits. It doesn't register a marketplace, it doesn't restrict the entries inside a marketplace it allows, and it doesn't block `--plugin-dir`; the `disableSideloadFlags` setting rejects that flag.

You can also spell the key `allowedMarketplaces`. That alias requires Claude Code v2.1.232 or later and older clients ignore it, so keep the canonical name in a file that a mixed fleet reads.